**Troubleshooting: Claude Code cross-session messaging does not reach a session**

Cross-session messaging is the Claude Code feature for sending messages between your sessions. When it fails, check these causes in order.

**1. The version is too old for your operating system.** macOS and Linux, including Linux inside WSL 2, need Claude Code v2.1.224 or later. Native Windows needs v2.1.234 or later.

**2. The version is too old for your provider.** Amazon Bedrock, Claude Platform on AWS, Google Cloud (Anthropic managed), Google Cloud (Google managed), and Microsoft Foundry all require v2.1.248 or later.

**3. The other session is on a different machine.** On those five cloud providers, and with API key authentication, messaging works only between sessions on the same machine.

**4. The sending session is not connected to Remote Control.** Claude can find your cloud sessions and your sessions on other machines only from a session that has a Remote Control connection. Connecting takes a claude.ai sign-in plus the other Remote Control requirements.

**5. `ANTHROPIC_BASE_URL` points at a gateway.** Whenever this variable names a host other than `api.anthropic.com`, Claude Code turns off features such as Remote Control, no matter what the gateway forwards. Without Remote Control, sessions on other machines cannot be found. Apart from the features Claude Code itself turns off, availability through an LLM gateway matches the provider that the gateway forwards to, and some features, such as the deprecated Advisor, work only if requests are forwarded intact.